"Notifications" is the right name for what a user manages, and "webhook config" is the wrong one, because the second describes how the system is built instead of what the user understands. The pair illustrates a rule that interface text should take the end user's perspective and use simple language. Claude receives this rule from the frontend-design skill, part of Anthropic's Frontend Design plugin in the claude-plugins-official repository.